To shut down a work item in an environment, whether gracefully or by force, a client of the Claude API sends a POST to that item's path with `/stop` appended. Both `environment_id` and `work_id` go in the URL:

```
POST /v1/environments/{environment_id}/work/{work_id}/stop
```

The beta Environments API calls this operation Stop Work, and the request starts the graceful or forced shutdown of the item named in the path.